**What `allowManagedHooksOnly: true` lets run in Claude Code**

Setting `allowManagedHooksOnly` to `true` in Claude Code's managed settings (the settings an organization deploys) leaves three sources of hooks active. The first is hooks defined in managed settings. The second is hooks that the Agent SDK registers in process. The third is hooks from plugins that the managed settings force-enable through the `enabledPlugins` key. A configured hook that arrives by another route, such as a user or project settings file, does not run.

```json
{
  "allowManagedHooksOnly": true
}
```